A developer has snapped at a colleague who criticized her demo in anthropics/claude-code-playground, the GitHub repository of Claude Code setups, skills and demos kept by the Anthropic DevRel team. She asks herself what good conduct would look like now. The repository's Code of Conduct lists five examples of behavior that contributes to a positive environment. They are demonstrating empathy and kindness toward other people; being respectful of differing opinions, viewpoints and experiences; giving and gracefully accepting constructive feedback; accepting responsibility, apologizing to those affected by mistakes and learning from the experience; and focusing on what is best for the overall community, not just for individuals. Two apply directly to her: she can accept the feedback gracefully, and she can take responsibility by apologizing to the colleague and learning from it.